**Specification: storage and resume requirements for a Claude app eval runner**

*Scope.* These requirements cover the program that runs a Claude-powered app over eval inputs and grades the outputs. A rep is one repetition of a case.

**R1. Form.** The runner may be a script, a test file or whatever fits the repository. It stays simple and matches the surrounding idiom: another Click CLI where `scripts/` is full of Click CLIs, a pytest test where everything is pytest.

**R2. Location.** A new eval writes to `.claude/hillclimb/<flow>/baseline/` by default, leaving room for the `v1/`, `v2/`, ... siblings that later runs of the hillclimb loop add under the same parent. An existing layout that the team prefers may be kept on one condition: each case carries its full transcript, `usage`, cost and grade, all from the same model call.

**R3. Resume.** Restarting is idempotent at the (case, rep) key. A restart skips precisely the rows already written and never produces a duplicate-rep row that pairs one call's score with another call's transcript.

**R4. Case retries.** If the runner is able to re-run a failed case, it defines explicitly which attempt provides the grade, the transcript and the usage stored in the results.

**R5. Errors sidecar.** A sidecar file for harness failures is append-only across resumes. A (case, rep) appears in it once per failed attempt, and each row includes `model` and `usage` when the call completed. When the same (case, rep) later succeeds in `results.jsonl`, that success supersedes the earlier error rows.